**Customer.io plugin: new users**

The Customer.io plugin listing in the Claude marketplace ends with a note for people who have not used Customer.io before. It reads: "New to Customer.io? Create your account while you connect." By the listing's account, then, a newcomer can create a Customer.io account during the same process that connects Claude to Customer.io.